**An unfamiliar Plugin is not a reason to delete it**

Suppose an automated pipeline in a Claude Enterprise organization comes across a Plugin that it never created. That alone does not justify removal, because members and administrators can add Plugins in claude.ai, and this may be one of theirs. The caution matters because the Plugins API's permanent deletion call covers organization-owned Plugins and member-owned ones alike, including those of people who have already left the organization. The call in question is Delete Plugin, `DELETE /v1/organizations/plugins/{plugin_id}`.